Three weaknesses are attributed to the traditional RNA velocity methods velocyto and scVelo in the scvi-tools skill of Anthropic's bio-research plugin: they assume a steady-state or dynamical model, they are sensitive to noise, and they don't handle batch effects. The skill's reference file `rna_velocity_velovi.md` lists three answers to these problems, namely probabilistic modeling, better uncertainty quantification and integration with the scVI framework. The method it credits with those features is veloVI.